**`BetaManagedAgentsWorkflowRunErrorObject`**

`BetaManagedAgentsWorkflowRunErrorObject` is a union in the beta Claude Managed Agents API that says why a workflow run did not finish or was not created. Timeout, Program and Unknown errors are among its variants, and more types may be added. On the `workflow_run.status_ended` event, a client that meets an error `type` it does not recognize should rely on the event's `result.type`.

```
BetaManagedAgentsWorkflowRunErrorObject =
  BetaManagedAgentsTimeoutWorkflowRunErrorObject
  or BetaManagedAgentsProgramWorkflowRunErrorObject
  or BetaManagedAgentsUnknownWorkflowRunErrorObject
  or 2 more
```